**Q: I've been coding claims for years. Will the Claude for Healthcare procedure-coding skill add modifiers and catch bundling problems for me?**

It won't. The procedure-coding skill excludes four things from its scope: modifiers, NCCI bundling edits, MUE units and payer-specific code substitutions. Its README in anthropics/healthcare explains that these depend on payer rules, and those rules are not present in the clinical documentation. The skill assigns CPT and HCPCS Level II codes from encounter documentation, so modifiers, bundling checks, unit limits and any codes a particular payer wants substituted have to be handled outside the skill.